An engineer at a logistics company is deciding what his server should say back to Zoom when a notification arrives but his own database write fails. His instinct is to answer with an error. The partner-built Zoom plugin for Claude recommends the opposite in its "Meeting Details with Event Subscription" guide: return HTTP 200 to webhooks even on processing errors, in order to prevent retries. The advice concerns processing errors, and the guide's sample still answers 401 to an invalid signature. The guide also recommends storing events for audit, logging all of them for debugging and compliance. Its sample does both steps:

```javascript
meeting.events.push({
  type: event,
  timestamp: new Date().toISOString(),
  data: payload
});
// ...
res.status(200).send();
```

With every event logged, he has the payload available when he debugs the failed write.